A very long address or a page title with a line break cannot be reported as is in the Claude API's browser use tool (`browser_toolset_20260801`). Titles and URLs are capped at 4,096 characters each, and they must exclude newlines, other control characters, and Unicode line or paragraph separators. Counts are capped as well, at 100 tabs and 200 state changes per report. The API enforces all of this on the `browser_state` content block, the structure in which your application lists its open tabs.